At a landscaping firm, Tobias has a skill that his team wrote for drafting planting estimates, and he also wants one of the built-in skills in the same request. He is unsure how the Claude Messages API (`POST /v1/messages`) tells the two kinds apart.

Each entry in `container.skills`, the list of skills to load in the container, says so in its `type` field: `"anthropic"` marks a built-in skill and `"custom"` marks a user-defined one. The entry also needs a `skill_id` of 1 to 64 characters. The `version` field is optional, likewise 1 to 64 characters, and holds either a skill version or `"latest"` for the most recent version.

```json
{
  "container": {
    "skills": [
      {"type": "anthropic", "skill_id": "BUILT_IN_SKILL_ID"},
      {"type": "custom", "skill_id": "TEAM_SKILL_ID", "version": "latest"}
    ]
  }
}
```

Tobias replaces the two placeholder IDs with the real ones.